**When a hook-rejected message still reaches Claude**

A message that a hook rejects mid-turn does not always vanish. In the TypeScript Agent SDK, Claude Code can hold it for a turn of its own, send you a result for it, and keep its text in the conversation where Claude reads it on the following turn. This is a stop, unlike the drop that a block alone causes at pickup. Two kinds of `UserPromptSubmit` output trigger it: one setting `continue: false`, with or without `decision: "block"`, and a prompt hook's `ok: false` answer when `continueOnBlock: true` is not set.